**Q: I set a compaction threshold once in my Claude Python agent and it runs without errors. Am I done?**

Not yet. SDK-based context compaction, enabled by `compaction_control`, replaces conversation history with a summary, and summaries lose information. The Claude Cookbook tutorial of November 24, 2025 recommends monitoring when compaction triggers, verifying that quality is maintained and adjusting the threshold to your specific needs. Tasks requiring extensive historical context call for a higher value.

If you compact manually in a chat loop, the total to compare against your threshold includes cache tokens. Here `response` is the result of `client.messages.create`:

```python
usage = response.usage
total_input_tokens = (
    usage.input_tokens
    + (usage.cache_creation_input_tokens or 0)
    + (usage.cache_read_input_tokens or 0)
)
total_tokens = total_input_tokens + usage.output_tokens
```

On Opus 4.6, the tutorial recommends server-side compaction instead.